The math reference of Anthropic's `k12-lesson-differentiation` skill sets page limits on the documents Claude produces when it adapts a lesson into tiers. The teacher document, which is the differentiation plan covering all levels, may run to a maximum of 3 pages. Each of the three student worksheets, for Group A, Group B and Group C, is limited to 2 pages.